**Briefing: Flex and the infrastructure behind Claude at DoorDash**

**What Flex is.** Flex is an internal platform that DoorDash built with the Claude Agent SDK and Claude models. DoorDash co-founder and CTO Andy Fang described it to Boris Cherny, creator of Claude Code, in an Office Hours conversation. He called it an infrastructure investment.

**What it provides.** According to Fang, Flex offers VMs (virtual machines) in the DoorDash cloud. On them, people can spin up Claude sessions that are "blessed by security" and have access to the right type of tools, which lets them fire off Claude sessions in the cloud. DoorDash's AI code review agent is powered on top of the same platform.

**Why DoorDash was investing in automation.** Fang said Claude use was widespread across the organization, whether through Claude Code or through Claude models in other harnesses. The company wanted to tap the increased throughput with as little friction as possible, so it was putting more into automation, including CI/CD (continuous integration and delivery) and AI code review agents built using Claude.

**Security's role from the start.** When DoorDash introduced Claude Code, it worked closely with its IT security teams on a special procurement and review process for AI tools. The landscape was changing so quickly that the company wanted near-immediate access for its people.

**What Fang credited.** He pointed to executive leadership support and a partnership with IT, security and engineering, aimed at fast access, loose budgets at first and freedom to explore. When Cherny remarked that security is not negotiable, Fang agreed, saying the security team had moved quickly with the industry while keeping watch on the kinds of tools in use.